# Worked example: confirming an edit with two tools in the MCP Inspector

A developer has written a Model Context Protocol (MCP) server in Python with two tools. `read_doc_contents` takes a document ID and returns the document's text, and `edit_document` modifies a document's content. The question is whether an edit made by one tool is visible to the other. The MCP Inspector, the browser-based tester that ships with the Python MCP SDK, can answer it by running tools one after another.

**Step 1: open the form.** In the Tools tab, the developer selects `edit_document`. Selecting a tool brings up its details and the input fields used to test it, which is why this part of the Inspector sees most of the debugging work.

**Step 2: make the edit.** The fields get these values:

| Field | Value |
|---|---|
| `doc_id` | `deposition.md` |
| `old_str` | `This` |
| `new_str` | `A report` |

The developer clicks "Execute Tool". That is the label in Inspector version 2, which `mcp dev` now starts; version 1 called the button "Run Tool". The tool result reports Success.

**Step 3: read the document back.** Next the developer selects `read_doc_contents`, enters the same ID, `deposition.md`, and executes it.

**Step 4: check both status and content.** Testing any tool ends with two checks, one for success and one for the expected output. Here the result shows Success, and the returned text begins "A report deposition covers". The replacement string is in place, which confirms that the change from `edit_document` was applied and that the two tools work together.